**A campaign question that never loads billing data**

When a user asks about campaign attribution, Claude needs `reference/marketing.md` and has no use for `finance.md` (revenue, billing metrics), `sales.md` (opportunities, pipeline) or `product.md` (API usage, features). An Agent Skill such as Anthropic's `bigquery-skill/` example makes that selective reading possible by storing each area in its own file under `reference/`. Few tokens are spent and irrelevant material stays out of context. For Skills that span multiple subject areas, this pattern is called domain-specific organization.